**Changing an existing rollup rule in TRES Finance**

The way to change a rollup rule through the TRES Finance MCP connector depends on whether it has activated. For an active rule, editing is unavailable and recreating it is the only route. A rule still in PENDING status offers two choices: delete it and create it again, or edit it in place. The tres-rollup-rules skill for Claude Code warns that an in-place edit can race with activation. Such an edit is made by adding one top-level field to the creation request:

```
ruleId: <id>
```